**Environment variables the Claude Code chat panel doesn't act on**

You might set a variable in VS Code's environment, or add it to the `environmentVariables` setting, and see no change in the Claude Code extension's chat panel. For one family of variables that outcome is expected. Any variable with the prefix `CLAUDE_CODE_RESUME_` does nothing in the chat panel when set in either of those places, so moving it from one to the other won't make it take effect.